**Diagnosing a failed spend limit call**

An unknown, expired or revoked API key produces a 404 `not_found_error`, the same response as a missing resource. Leaving out the `x-api-key` header gives 401 `authentication_error`, and a key without `read:spend_limits` or `write:spend_limits` where needed gives 403 `permission_error`. Bad input, an unsupported parameter value, a page cursor that doesn't match the current parameters or an unmet precondition yields 400 `invalid_request_error`. Exceeding the rate limit brings 429 `rate_limit_error`, and an internal failure brings 500 `api_error`. These are the error responses of the Claude Enterprise Admin API, in public beta for Enterprise organizations that have usage credits enabled.